**Glossary: credentials for Claude Platform organizations**

**Admin credential.** An Admin API key or token that lets a program manage an Anthropic organization. What the program can do varies by credential. The possibilities include managing members, invites, and workspaces with the Admin API, reading activity records with the Compliance API, and reporting usage and cost with the Usage and Cost Analytics API.

**Developer API key.** One of the two kinds of API key. Its job is the APIs that call Claude, for example Messages, Files, and Managed Agents.

**Admin API key.** The other kind of API key, used with the APIs that manage and report on an organization. Sending a message to Claude is outside its abilities.

**Console Admin API key.** An Admin API key for an organization managed in the Claude Console (`platform.claude.com`). It reaches the whole organization. It is a stored secret, and the organization rather than any person is its owner. Typical holders are automated jobs that lack an identity provider and tools that accept only a key.

**Token with the `org:admin` scope.** The second credential for a Claude Console organization, also reaching the whole organization. It is short-lived and acts as a person or a service account. A person at a terminal uses one, and so does an automated job whose platform has an identity provider. When `org:admin` is the token's only scope, the token can't call Claude.

**Enterprise Admin API key.** The credential for an organization managed in Claude Enterprise (`claude.ai`). Its reach is limited to what its scopes allow.